A row merged by mistake is harder to untangle in a spreadsheet than in a CRM, so Claude is instructed to ask, not guess, whenever a contact's identity is unclear. Email address is the first thing compared; name and company come second. This row matching replaces the API search used with HubSpot, and Anthropic's Small Business plugin calls it the only real difference between the HubSpot path and the lightweight CRM in its crm-autopilot skill.